No API key and no local install are needed for Claude to reach an organization's apps and cloud devices through this plugin. Setup consists of signing in and picking which organization to connect. The sign-in uses the person's Revyl account, because the plugin being connected is Revyl, listed in the Claude marketplace on claude.com.